Kofi founded a small invoicing product and tracks forty numbers on one flat dashboard. He cannot say which of them matter most.

The metrics-review skill in Anthropic's Product Management plugin, found in the GitHub repository anthropics/knowledge-work-plugins, sorts numbers into a hierarchy of three levels. At the top sits the North Star metric, the single metric that best captures the core value the product delivers to users. Below it are L1 health indicators, covering acquisition, activation, engagement, retention, revenue and satisfaction. At the bottom are L2 diagnostic metrics, used for drill-down.

Kofi has never defined such a structure, and the skill accounts for that. If the user has not defined a metrics hierarchy, it tells Claude to help identify the North Star and key L1 metrics before proceeding. For Kofi, that conversation comes ahead of any trend analysis.